**Brevity can redirect a conversation**

A booking agent built on the Claude API is told to answer more briefly so that each turn finishes sooner. The user now reads less, and the next message may differ from the one that a fuller reply would have drawn. Trimmed output in a multi-turn agent thus reaches beyond the single reply and can alter what happens afterward. To measure that, the test must let the user's side react to what the agent wrote. The instrument needed is an eval whose user turns respond to the replies.